**Navigating the `/workflows` and `/mcp` lists in Claude Code**

The `/workflows` and `/mcp` lists in Claude Code were brought in line with other lists in version 2.1.281 (September 23, 2026). They paged with PgUp/PgDn and Home/End, and they took j/k and the mouse. Their arrows followed rebinds of the `select:previous` and `select:next` actions. One key was specific to `/workflows`: pressing `x` stopped the run that the pointer was on.